**Rejecting oversized content from a Claude Code hook script**

To refuse content that goes over a configured limit, a sample Claude Code hook in Anthropic's plugin-dev toolkit sends a JSON message to standard error and exits with status 2:

```bash
echo '{"decision": "deny", "reason": "File exceeds configured size limit"}' >&2
exit 2
```

The redirection `>&2` routes the message to stderr, and the `reason` field states why the operation was denied. These lines execute when the measured content length is greater than the maximum file size taken from configuration. They close the example script of the Configuration-Driven Hooks pattern in the toolkit's hook-development reference.